**Review: a managed settings file that ties Claude Code to one claude.ai organization**

The change under review, for a Claude for Enterprise organization, was proposed for distribution only as server-managed settings from claude.ai:

```json
{
  "forceLoginMethod": "claudeai",
  "forceLoginOrgUUID": ["xxxxxxxx-xxxx-xxxx-xxxx-xxxxxxxxxxxx"]
}
```

**The keys are correct.** `forceLoginMethod` set to `"claudeai"` directs developers to claude.ai sign-in, and `forceLoginOrgUUID` requires their claude.ai logins to belong to a listed organization. For Claude for Teams or Enterprise, the ID appears at claude.ai/admin-settings/organization.

**Change the delivery.** A developer receives server-managed settings only after authenticating into the organization, so they can't redirect a first login. Deploy both keys through device management tooling. Because this organization also distributes server-managed settings, keep both keys there too until every client runs v2.1.299 or later.

**Check the list before shipping.** A claude.ai login to an unlisted organization produces an error, and Claude Code exits at startup when the claude.ai credential in use belongs to one, including a login already on the machine. Add any second organization that should keep working to the array.

**Correct the claim that this blocks all other logins.** On v2.1.212 or later, every login path applies `forceLoginMethod`: the terminal, the VS Code extension, the Agent SDK, `claude setup-token`, `/install-github-app`, and the gateway. On the terminal's interactive login screen, though, reached by `/login` or first-run onboarding, `claudeai` or `console` pre-selects a method and shouldn't be trusted to block others.

**Record the token gap.** Terminal, VS Code, and Agent SDK logins verify `forceLoginOrgUUID` for claude.ai accounts. `claude setup-token` and `/install-github-app` enforce only `forceLoginMethod`, so they can mint a token in another organization.